**Why an accepted origin isn't enough for a browser MCP client**

A browser client needs more than a place on the accepted-origins list of a protected Model Context Protocol (MCP) server, because accepting an origin leaves CORS disabled. Its preflight requests must be answered ahead of authentication, and the `WWW-Authenticate` header, which carries the server's challenge, must be exposed to it. Both are the work of CORS middleware, which the server needs in addition to its origin settings.